**Q: When a Claude Code background session picks up a workflow that was carried over, does it just run it from the handoff file? That's how I remember it working.**

That was the earlier behavior. On October 14, 2026, Claude Code 2.1.300 changed background sessions so that they resume a carried workflow through the Workflow tool's approval instead of running it from the handoff file. The resumption now goes through the Workflow tool's approval step. If you're used to the workflow continuing straight from the handoff file, expect it to pass through that approval on 2.1.300. You can confirm your installed version with `claude --version`.